"Claude Agent" holds a specific place in the Claude Managed Agents (beta) branding guidelines: it is allowed, and it is marked as preferred for dropdown menus. It should not be confused with "Claude Code Agent" or "Claude Cowork Agent", which look similar and are both disallowed. Partners are not obliged to use Claude branding at all, so the label matters when a product chooses to reference Claude.